A chess-analysis site has long turned on reasoning with `thinking: {"type": "enabled"}`. On the day it points ongoing games at Claude Sonnet 5.6, each request comes back as a 400 error.

Claude Sonnet 5.6 is one of the models with preserved thinking, the feature that decides which earlier thinking blocks a model can use, and these models reject `"enabled"`. The group is Claude Fable 5.2, Mythos 5.2, Fable 5.1, Mythos 5.1, Opus 5.6, Opus 5.5, Sonnet 5.6, Sonnet 5.5, and Haiku 5.5.

When a conversation moves to one of them from a model whose requests set `"enabled"`, change the type:

```text
thinking: {"type": "adaptive"}
```

Dropping the `thinking` parameter altogether also works, because these models then use adaptive thinking. The conversation history itself should be sent whole, with its thinking blocks left in.